**When someone says "clip this episode"**

A request like "clip this episode" asks for the highlights of a long recording in short form. A livestream, interview, or podcast can yield captioned YouTube Shorts, Reels, and TikToks built from its best moments, and a podcast with only audio can yield audiograms. Within Descript's plugin in the Claude marketplace, such requests belong to `create-clips`.